`anthropic[aiohttp]` is the install target that adds the aiohttp backend to the Anthropic Python SDK. It is intended for high-concurrency async workloads against the Claude API. After installation, the async client moves off its default httpx2 backend when `DefaultAioHttpClient()` is passed as `http_client`:

```python
from anthropic import AsyncAnthropic, DefaultAioHttpClient

async with AsyncAnthropic(http_client=DefaultAioHttpClient()) as client:
    ...
```